**The permissiveness ranking for group installation settings**

The permissiveness ranking settles plugin access for a Claude Enterprise member who is in several groups holding an installation setting for the same plugin. From most to least permissive it runs `required`, `auto_install`, `available`, `not_available`, and the highest value among those groups applies. Members outside all such groups receive the organization-wide value. Groups here are the role-based access control groups managed in User management, and deleting one removes its settings from every plugin.